**Can Claude work with the tools I already use, our internal company knowledge, and the web? Or is it limited to what I type in?**

Claude has three features for this: Connectors, Enterprise Search, and Research. Together they cover working with your tools, your company's knowledge, and the web. Two of them depend on your plan. Research requires a paid plan, which means Pro, Max, Ultra, Team, or Enterprise. Enterprise Search is narrower and requires a Team or Enterprise plan. The Claude 101 course on Claude Academy covers all three after its material on projects, artifacts, and skills, and each lesson notes where a plan requirement applies.